Every Monday a project coordinator pastes the same background into an AI chat window before asking for help on a migration that has run for weeks. He would rather ask inside the Slack channel where the work is already being discussed.

Claude Tag (beta) is built for that setting, because it brings Claude into Slack as a teammate. He mentions @Claude in the channel, and Claude reads the thread, uses the tools that have been connected, does the work, and reports back. The weekly pasting becomes unnecessary because Claude Tag remembers what happens in each channel, so long-running work doesn't need re-explaining. It can also watch a channel and step in on its own, but only when the team allows it to.